**The advisor tool's `max_tokens` also informs the advisor**

Setting `max_tokens` on the advisor tool definition (`advisor_20260301`, beta on the Claude Messages API) does more than cut the output off at a fixed length. The server also passes the advisor model, which gives guidance to the executor model, its remaining-token budget. The advisor then shapes its response to fit that budget. The setting is therefore both a hard ceiling on each call and information that the advisor uses while it writes.